Showing a user how much of a plan window is consumed, when it resets and what it covers takes three fields from the TypeScript Agent SDK's `/usage` report. The consumed share, on a 0-100 scale, is `percent`. The reset time is `resets_at`, either an ISO 8601 timestamp or `null`. What a scoped meter applies to is in the optional `scope`, whose `model` or `surface` entry holds the server's `display_name` label. All three belong to each row of `rate_limits.limits` in `SDKUsageReport`, an experimental type available from Agent SDK v0.3.273.